`ANTHROPIC_AUTH_TOKEN`, like `ANTHROPIC_API_KEY`, overrides Workload Identity Federation completely when it remains in the environment of an Anthropic SDK client. Both variables rank above the federation settings in credential precedence, the order in which the SDK resolves credentials. A migration away from API keys should remove them:

```bash
unset ANTHROPIC_API_KEY
unset ANTHROPIC_AUTH_TOKEN
```

Assigning an empty string is not a safe substitute, because a variable set to an empty string can still occupy its slot in the precedence chain.